**Can our activity log record "tool executed" whenever an approval request comes back 200?**

Not for calls from a dynamic workflow run's threads in Claude Managed Agents (beta). A tool confirmation that arrives too late gets a 200 as well, so the status code can't distinguish "ran" from "ignored".

Lateness works like this: once the run is finished with a thread, or the run itself ends, any call from that thread still waiting on your client is void. The server writes no result for it, and if you later send a tool result, it can refuse that with a 400.

An interrupt is a different case. After a `user.interrupt`, the call might still be waiting on you, so it still needs an answer. Log "approval sent" on a 200, and don't infer execution from it.